**Reviewing a pull request that changes the model to Claude Opus 5.6**

A reviewer sees a one-line change that swaps an earlier model's ID for `claude-opus-5-6` and wonders whether the other request settings will still be accepted. Some settings can lead Claude Opus 5.6 to return a 400 error, so the reviewer needs the place where they are written up. That place is in the model's migration guide, in the part titled "Request requirements," reachable at https://platform.claude.com/docs/en/models/opus-5-6/migration-guide#request-requirements.